Several plugins contribute pieces to each prompt in a podcast editing suite, so the final shape of a request to Claude isn't known until send time. The maintainer wants repeated prompt content reused, and would rather not write code that digs into the assembled JSON to tag the final piece.

Prompt caching in the Claude Messages API has an option that removes that step. Its marker, `cache_control`, can be set at the top level of the request body, next to `model` and `messages`. The API then places it automatically on the last cacheable block. The alternative is manual placement, where the developer attaches `cache_control` to the last block of the prompt's stable prefix.

A raw HTTP body for `/v1/messages` using automatic placement:

```json
{
  "model": "claude-opus-5-6",
  "max_tokens": 16000,
  "cache_control": {"type": "ephemeral"},
  "system": [{"type": "text", "text": "<show notes and editing guide...>"}],
  "messages": [{"role": "user", "content": "Suggest chapter titles."}]
}
```